**How much streaming error logic does Anthropic expect me to write myself?**

Less than you might think. The recommended practice is to rely on the Claude SDKs' built-in message accumulation (assembling streamed events into a message) and error handling. In the Python SDK, for instance, `get_final_message()` streams internally and returns the complete `Message` object:

```python
client = anthropic.Anthropic()

with client.messages.stream(
    max_tokens=128000,
    messages=[{"role": "user", "content": "Draft a project plan."}],
    model="claude-opus-5-6",
) as stream:
    message = stream.get_final_message()
```

Your code still decides how to recover after an interruption. Resume from the most recent text block, remember that tool use and thinking blocks can't be partially recovered, and resend rather than continue when the request used structured outputs or strict tools.